A developer debugging a property-listing agent has the run open in one browser tab. He pastes the same link into a second browser on his machine, and it does not work, although refreshing the first tab does.

The link came from `ant beta:sessions connect` with `--web`, which serves the Console's viewer for a Managed Agents session from a local `ant` CLI server on `127.0.0.1`. The printed URL works once, within two minutes. The first tab used it up. Reloading that tab is fine, but the URL cannot be opened anywhere else, and a link left unopened for more than two minutes no longer works either.

To get the viewer in the second browser, he runs the command again and opens the new URL in time:

```sh
ant beta:sessions connect <session-id> --web --no-browser
```

`--no-browser` keeps `ant` from opening the browser automatically.